**Sending a prompt to an agent and reading the reply**

Running a configured agent takes three steps in the Claude Agent SDK for Python. A client is opened as an async context manager with the agent's `ClaudeAgentOptions`, the prompt goes out through `query()`, and the code loops over `receive_response()`. Inside the loop, the application deals with `AssistantMessage`, `UserMessage` and `ResultMessage` objects. Both methods belong to `ClaudeSDKClient`, imported from `claude_agent_sdk`.

```python
from claude_agent_sdk import ClaudeSDKClient

async with ClaudeSDKClient(options=options) as client:
    await client.query("Do the thing")
    async for message in client.receive_response():
        ...
```